# Prediction drill: one action, which Managed Agents webhooks?

Claude Managed Agents (beta) sends webhook events when resources change state, and some actions affect dependent resources too. Predict the events for each action before reading the answer.

**You archive a vault that holds three credentials.**
Expect `vault.archived` plus three `vault_credential.archived` events. Deleting the vault works the same way, with `vault.deleted` and one `vault_credential.deleted` per credential. Those credential events also fire when you archive or delete a single credential directly. The remaining credential events are `vault_credential.created` and `vault_credential.refresh_failed`.

**You archive an agent that a deployment uses.**
The deployment is archived as well and sends `deployment.archived`, the same event that archiving it directly would send.

**You delete that agent instead.**
The result depends on the deployment. One with a schedule is archived when its next scheduled run comes around. One with no schedule is not archived automatically.

**You archive a session. Which event reports the end of its primary thread?**
Only `session.status_terminated`. The thread event `session.thread_terminated` is for child threads, and the primary thread never sends it.

**A subagent, an advisor and a workflow run all finish.**
The subagent's thread becomes `idle`, not `terminated`. The advisor's thread terminates once the consultation is complete. The workflow run's threads terminate when the server archives them, by the end of the run.

**You rename a session and later delete it permanently.**
The rename sends `session.updated`, which covers property changes such as name or configuration. The deletion sends `session.deleted`, and afterward no session object exists to fetch.